**Speeda connector: which tools handle company and KPI lookups?**

Nine of the tools on the Speeda connector's listing in Claude's marketplace deal with companies and their KPIs (key performance indicators). Two are bulk lookups: `bulk_lookup_companies` and `bulk_lookup_kpis`. Two are single-company fetches: `fetch_single_company` and `fetch_kpis_by_single_company`. The remaining five are `fetch_company_report`, `get_company`, `get_company_industries`, `get_company_issues` and `get_company_issue_by_id`. The names pair a bulk version with a single-company version for both company lookups and KPI lookups, and `get_company_issues` sits beside `get_company_issue_by_id`, whose name points to retrieving one issue by its ID.